A computer science student building a study-group app for a class project has her random values generated and saved. Now she is unsure which address to send users to so they can approve access to Zoom, and what to attach to it.

In the state + PKCE example from the Zoom plugin's OAuth skill (partner-built, in Anthropic's knowledge-work-plugins repository), the app redirects to `https://zoom.us/oauth/authorize` with six query parameters: `response_type=code`, `client_id`, `redirect_uri`, `state`, `code_challenge` and `code_challenge_method=S256`. The `state` value protects against CSRF (Cross-Site Request Forgery). The last two parameters belong to PKCE, which protects against interception of the authorization code.

```javascript
const authURL = new URL('https://zoom.us/oauth/authorize');
authURL.searchParams.set('response_type', 'code');
authURL.searchParams.set('client_id', CLIENT_ID);
authURL.searchParams.set('redirect_uri', REDIRECT_URI);
authURL.searchParams.set('state', state); // CSRF protection
authURL.searchParams.set('code_challenge', code_challenge); // PKCE
authURL.searchParams.set('code_challenge_method', 'S256');

res.redirect(authURL.toString());
```